The datapack-builder skill, in the investment-banking plugin of Anthropic's financial-services GitHub repository, fixes how a finished data pack (a standardized Excel workbook of financial data) is named and saved. Its final delivery checklist requires the filename to follow this convention:

```
CompanyName_DataPack_YYYY-MM-DD.xlsx
```

The file must be saved to outputs under that naming convention, and all quality control checks must have passed.